After three acquisitions, a property-management software firm has inherited Claude integrations on five platforms. Its platform engineer needs to know what to register so that the firm's approved Anthropic programs can apply to each one.

Linked cloud accounts sort the five platforms under three kinds of account. Each is an account that the firm proves it administers, through Anthropic's Verification Portal.

| What you link | Platforms covered in it |
| --- | --- |
| AWS account | Amazon Bedrock and Claude Platform on AWS |
| Google Cloud project | Claude Models on Google Cloud (Anthropic managed) and Claude Models on Google Cloud (Google managed) |
| Azure subscription | Claude in Microsoft Foundry |

The engineer lists the accounts, projects, and subscriptions behind the integrations, and links only those that should have the programs. If the firm's own customers use Claude through its product on Claude in Microsoft Foundry, the Anthropic account team links the Foundry organization instead.